**Activation, clarity and omissions seen through other users**

One person's habits cover only part of how an Agent Skill gets used, which leaves gaps that person may not run into. Colleagues can help close them. Hand them the Skill, observe their usage, and find out three things: if it triggers at the expected moments, if the instructions read clearly, and what it lacks. Folding those findings back into the Skill is the practice of gathering team feedback.